`DumpResponse(true)` on an `*anthropic.Error` returns the serialized HTTP response of a call that the Claude API answered with a non-success status. Its companion, `DumpRequest(true)`, returns the serialized HTTP request. Both are debugging aids in the Anthropic Go SDK, and their results are wrapped in a `string(...)` conversion for printing. Obtain the `*anthropic.Error` value first by way of `errors.As`.

```go
var apierr *anthropic.Error
if errors.As(err, &apierr) {
	println(string(apierr.DumpResponse(true))) // serialized HTTP response
	println(string(apierr.DumpRequest(true)))  // serialized HTTP request
}
```